`pause_turn` is a stop reason on the Claude API that appears when a server-side tool hits its iteration limit, and the request must be sent again to continue. The beta tool runner in the Go SDK (`BetaToolRunner`) resumes such a turn by itself, so the calling code needs no re-send logic. The runner also handles truncated output: when `max_tokens` cut off a tool call, it doesn't run that call.